A recruiting app asks Claude, in its prompt, to print interview details in a fixed layout, then scrapes them with regular expressions that break often. Tool use on the Claude API replaces the scraping: the developer describes a function, and Claude returns structured arguments for it.

Tools travel in a `tools` array sent alongside the user message in the Messages API request. The definition below has a `name`, a `description` and an `input_schema`, a JSON Schema object describing the arguments to pass. With the Anthropic Python SDK:

```python
import anthropic

client = anthropic.Anthropic()
tools = [{
    "name": "schedule_interview",
    "description": "Schedule an interview with a candidate.",
    "input_schema": {
        "type": "object",
        "properties": {
            "candidate": {"type": "string"},
            "start": {"type": "string", "format": "date-time"},
        },
        "required": ["candidate", "start"],
    },
}]
response = client.messages.create(
    model="claude-opus-5-6",
    max_tokens=1024,
    tools=tools,
    messages=[{"role": "user", "content": "Interview Dana on March 30, 2026 at 10am."}],
)
```